**`SHA-256(0x00 || entry)`**

`SHA-256(0x00 || entry)` is the RFC 6962 formula for a leaf hash in the Access Transparency transparency log, a beta feature of the Claude Compliance API. The `entry` is one schema-version byte, then the UTF-8 bytes of RFC 8785 (JSON Canonicalization Scheme) JSON holding that version's fields, taken from the event as the Activity Feed serves it. Interior Merkle tree nodes use a different prefix: `SHA-256(0x01 || left || right)`. In Python:

```python
import hashlib

def leaf_hash(version: int, canonical_json: str) -> bytes:
    entry = bytes([version]) + canonical_json.encode("utf-8")
    return hashlib.sha256(b"\x00" + entry).digest()

def node_hash(left: bytes, right: bytes) -> bytes:
    return hashlib.sha256(b"\x01" + left + right).digest()
```